**`client.beta.compliance.review.items.retrieve` (Python)**

`client.beta.compliance.review.items.retrieve` is the Anthropic Python SDK method that reads one flagged message from a Safety Case, in the Safety Cases API (beta, part of the Compliance API). Its argument is the message's `item_id`, taken from the case's `transcripts` list. The result holds the message and the sender that Anthropic recorded, and `to_json()` turns it into printable JSON.

```python
client = anthropic.Anthropic()

item = client.beta.compliance.review.items.retrieve("msg_01XFDUDYJgAACzvnptvVoYEL")

print(item.to_json())
```